A production supervisor is reading the morning report and sees a cause listed beside yesterday's stoppage. She needs to know whether someone verified it on the machine or whether it is still a suggestion.

The breakdown-diagnosis skill in Anthropic's Claude for Manufacturing plugin keeps that distinction visible. Its diagnosis stays advisory until a technician confirms it. The downtime record, which the skill emits for the next production report, carries that state explicitly, so the report cannot present an unconfirmed cause as established.

Similar handling applies to the preventive maintenance (PM) adjustment, the interval or procedure change that Claude proposes for that asset and failure mode. The adjustment is a draft for the planner, who owns that schedule. Each decision therefore has a named owner: the technician confirms the cause, and the planner applies any change to the PM plan.